Passwords, payment details, health details, government IDs and private information about other people should all stay out of a Configure profile, the portable memory that a user carries across AI assistants and can ask Claude to add to. This warning to users appears in the Claude marketplace on claude.com, in the listing for the Configure Memory plugin.